**Setting the model in Claude Agent SDK V2 calls**

Selecting a model works the same way whether TypeScript code creates a session, resumes one, or makes a one-shot call with the Claude Agent SDK V2 API. The value, for example `'sonnet'`, goes under the `model` key of an options object. That object is passed to `unstable_v2_createSession` for a new session, to `unstable_v2_resumeSession` for an existing session, and to `unstable_v2_prompt` for a one-shot call.

```typescript
const result = await unstable_v2_prompt('Question?', { model: 'sonnet' });
```